**Finishing up once the files are recopied**

Copying `.env`, and possibly `compose.config.yaml`, into the new Compose directory replaces whatever you had changed there for the new self-hosted Claude Managed Agents release, so those changes must be made again. At this point the old containers are also up, because rerunning the name-recording script `keep-names.sh` required them. The next part of the upgrade takes the old stack down before anything else. Stay in the old Compose directory and carry on with that step, "Start the new release".